**Code review: limiting environment variables for Claude Code HTTP hooks from an Agent SDK app**

*The change.* An application built on the Agent SDK passes this object through the SDK's `managedSettings` option. Its HTTP hook, a Claude Code hook that sends an HTTP request, sets the header `Authorization: Bearer $HOOK_TOKEN` and names `HOOK_TOKEN` in its own `allowedEnvVars`.

```json
{
  "httpHookAllowedEnvVars": ["MY_TOKEN", "HOOK_SECRET"]
}
```

*Comment 1: wrong option.* Claude Code ignores an `httpHookAllowedEnvVars` list that has entries when it arrives through `managedSettings`. As written, this list does nothing. Move it to the SDK's `settings` option.

*Comment 2: the token won't pass once the list is live.* Listing `HOOK_TOKEN` in the hook's `allowedEnvVars` is required, since an HTTP hook can place a variable's value in a header only when it declares that variable there. With `httpHookAllowedEnvVars` unset, which is its default, that declaration is enough. Once the key covers the hook, the name has to appear in both places: the hook's own list and the key's list as merged across settings files. Unless another settings file supplies it, add it:

```json
{
  "httpHookAllowedEnvVars": ["MY_TOKEN", "HOOK_SECRET", "HOOK_TOKEN"]
}
```

*Comment 3: check who deploys the hook.* For hooks that the organization deploys, the key belongs in the organization's managed settings. For other hooks it can sit in any settings file. Arrays from different files merge, so review every file that sets the key to learn the effective list.